`{"body": false}`, sent as the `injection_location` value in an update to a Claude Managed Agents environment-variable vault credential, disables substitution of the secret into request bodies and leaves `header` as it was. Updates merge the two fields individually, so an unmentioned field keeps its current value. A session that is already running does not need to be recreated, since the change takes effect on that session's next operation.